**Q: I'm fairly new to the Claude API. Sometimes I want to give an instruction that only matters for one reply. Can I do that without paying tokens for it on every turn after that?**

Yes, a beta called turn-scoped system messages covers this case. Set `clear_at` to `next_user_message` on the system message. The message then renders for the current turn only, and after that it stays in the conversation history at no token cost. Anthropic announced the feature in the Claude changelog on September 1, 2026, as one of three betas that give long conversations more control. The header for this beta is `mid-conversation-system-clear-at-2026-08-21`.